The login went through without an error, yet when a marketing manager asks Claude for a cohort from the mobile project, Claude answers that Amplitude denied the request. Farid, the admin who did the setup, wonders what he broke.

The place to look is Amplitude. On Claude Tag's **Sign in to Amplitude as Claude** route, Claude acts as the dedicated Amplitude user that signed in, and Amplitude applies that user's roles and project access to every request. A successful sign-in can still be followed by a denial.

Farid should check two things for the dedicated user in Amplitude: whether it has access to the mobile project, and whether its role there covers what was asked. Any change should stay at the most limited role the channels need, because every member of those channels can ask Claude to use it.